**Members can't sign in to a tunneled MCP server from Claude**

When an identity provider is reachable only from inside a company's network, Claude Enterprise members cannot complete OAuth sign-in to an MCP server that depends on it, even though an MCP tunnel already reaches that MCP server. Claude has to call the identity provider, which acts as the OAuth authorization server, and it has no path there. The remedy is to carry those calls over the MCP tunnel as well. A public authorization server with public endpoint URLs, and without a source-IP allowlist that shuts Anthropic out, needs none of this work.